An on-call engineer, Kenji, notices that streamed replies in his writing app occasionally break off. His error handling checks only for HTTP 529, a check he wrote back when the app waited for complete responses, and that check never fires now that the app streams.

In Claude API streaming, the same condition can be reported as an event within the stream. The Claude documentation used in the July 2, 2024 Claude Cookbook guide on retrieval augmented generation stated that during periods of high usage a streaming response can send an `overloaded_error` event. That event corresponds to the HTTP 529 error code in a non-streaming context. Kenji should make his stream handler watch for `overloaded_error` and send it to the same handling code that he already uses for 529, so that both request styles treat an overload consistently.